**Q: If I disable skill creation in Claude Desktop on 3P, will everyone's current skills break? People rely on a few they already made.**

No, those skills keep working. In Claude Desktop on third-party (3P), setting `skillCreationEnabled` to `false` in the managed configuration stops users from creating or uploading skills in the app. Claude also stops offering to create a skill or to update one. What the key doesn't do is switch off existing skills, so the ones your users already rely on remain usable. The key defaults to `true`, which means users can create and upload skills until an administrator changes it to `false`.